# Self-test: true or false on Sign in with Claude

Decide on each statement about Sign in with Claude, a beta feature for signing users in to your application through `auth.claude.com`, before reading the answer.

**"Adding the feature forces my main session cookie off `SameSite=Strict`."**
False. One cookie must tie the sign-in's random values (`state`, `nonce`, and the PKCE code verifier) to the browser. It has to arrive on the redirect from `auth.claude.com`, so it needs `SameSite=Lax`. That can be a dedicated cookie, which leaves the main one at `Strict`.

**"The scopes `openid email` return the user's name."**
False. They cover identity and email address, which the approval page lists as **Confirm your identity** and **Share your email address**. The name needs `profile` as well.

**"With `openid email`, the user isn't asked to pick an organization."**
True. The approval page doesn't ask for one for these scopes.

**"The code verifier belongs in the authorization URL beside its hash."**
False. In Proof Key for Code Exchange (PKCE), the hash is called the code challenge, and only the hash goes in. The query string holds `response_type=code`, `client_id`, `redirect_uri`, `scope`, `state`, `nonce`, `code_challenge`, and `code_challenge_method=S256`.

**"A CLI tool that waits for the login result can let it finish on any machine."**
False. When an app waits for the sign-in's result, as a desktop, mobile, or CLI app does, the sign-in must complete on the device running that app. Otherwise, someone else can be signed in as your user.